A backend developer at a media company loops over his organization's Claude spending caps and tries to read a user ID from each one. The code works for some rows and fails on others, where no user ID exists.

The Claude API's List Spend Limits endpoint, `GET /v1/organizations/spend_limits`, describes what each limit applies to in the `scope` field. That field is a tagged union on `type`: the `type` value says which variant the object is, and each variant carries the identifier for its own scope. A limit on one user looks like this:

```json
{
  "type": "user",
  "user_id": "user_01WxYzAbCdEfGhJkMnPqRsTu"
}
```

His loop should check `scope.type` first and read `user_id` only when the type is `user`, handling the other variants separately. Because the endpoint is in beta, each request includes `spend-limit-reads-2026-09-26` in the `anthropic-beta` header.